**I'm drafting our company's internal rules for using AI. Should they just say what's allowed, or spell out what's banned too? And banned like what?**

Both, going by Anthropic's Enterprise AI Transformation Guide. In the AI governance framework that it describes, an organization's usage guidelines clarify acceptable applications while explicitly prohibiting problematic uses. The guide gives three examples of uses to prohibit: processing personally identifiable information in public AI models, making employment decisions without human oversight, and generating content that could expose the organization to legal liability. It introduces these with "such as," so they illustrate the category and are not a complete list. Usage guidelines are one of four governance components in the guide, with access controls, quality standards and compliance protocols.